Tunde runs a small Python backend for a project tracker. He wants an agent to return a plan containing a list of numbered steps, and he would rather not write out nested JSON definitions by hand.

The Python Claude Agent SDK offers structured outputs, meaning validated JSON that matches a schema, and Pydantic can generate that schema. He defines `BaseModel` classes, nesting one inside another with a field such as `steps: list[Step]`. He then calls `model_json_schema()` on the outer model and passes the result in `output_format` through `ClaudeAgentOptions`, which `query()` receives as `options`.

```python
from pydantic import BaseModel
from claude_agent_sdk import query, ClaudeAgentOptions

class Step(BaseModel):
    step_number: int
    description: str

class FeaturePlan(BaseModel):
    summary: str
    steps: list[Step]

messages = query(
    prompt="Plan how to add dark mode support to a React app.",
    options=ClaudeAgentOptions(
        output_format={
            "type": "json_schema",
            "schema": FeaturePlan.model_json_schema(),
        }
    ),
)
```

When the agent finishes, the result message's `structured_output` field holds the validated data.